**When the tolerance decides the process (claude-for-manufacturing geometry estimate)**

For a reamed bore, a key characteristic (KC) or a flatness callout, how tightly the feature must be held determines how it gets made, more than its shape does. A claude-for-manufacturing geometry estimate handles the opposite case too: if the drawing offers no tolerance and no general note covers the feature, `tolerance` is left null and the feature goes onto the `unreadables` list. That is the only situation in which a null is allowed. The required boolean that marks a tolerance as the thing deciding the process is `tolerance_driver`.